**I've got an active goal in Claude Code that's waiting on long background work, and Claude keeps getting prompted to check on it. Can I change how long it waits, or stop it?**

Both are possible with `CLAUDE_CODE_GOAL_CHECKIN_MINUTES`, which needs Claude Code v2.1.234 or later. It sets the number of minutes that background work may hold up an active goal before Claude Code asks Claude to check on it. The default is `30`, and `0` disables check-ins. For a two-hour wait:

```bash
export CLAUDE_CODE_GOAL_CHECKIN_MINUTES=120
claude
```

Use whole minutes written as plain digits. The ceiling is `10080`, which equals one week. Anything else, such as `1.5` or a number above the ceiling, counts as unset, and you fall back to 30 minutes.